**Sync automatically on a GitLab-hosted marketplace**

**Sync automatically**, when turned on for a GitLab-hosted organization plugin marketplace on claude.ai, starts a sync only for pushes to the project's default branch. That is also the branch organization sync reads the marketplace from. This holds for gitlab.com and for self-managed GitLab instances, both of which connect through a GitLab configuration, a feature in public beta.